A wrapper function written for an older Claude model may quietly add sampling settings to each Messages API call. Against Claude Sonnet 5.6 those extra fields can be the reason a request returns a 400 error, even when the prompt and model ID are correct. The rule for this model is to send none of them. The fields to delete are `top_k`, `top_p` and `temperature`, and all three have to go.